Lucía, on call for a small operations team, edits the list of masked headers, adds `Authorization` and `User-Agent` for good measure, and restarts the service. The proxy doesn't come back up.

The self-hosted Agent Proxy refuses to start when `SELF_HOSTED_AGENT_PROXY_REDACT_HEADERS` contains certain names. It rejects any header that Anthropic's check reads or that frames the request, such as `Content-Type`, `Content-Length`, `User-Agent`, `Origin`, or a method or path override. It rejects a name containing `*`. It also rejects `Authorization`, because the proxy already removes that header's value from every check.

Both of Lucía's additions are refused names. She removes them from the variable in the systemd service file or pod spec, keeps names like these, and restarts:

```sh
SELF_HOSTED_AGENT_PROXY_REDACT_HEADERS=Cookie,X-Api-Key
```

The `Authorization` value stays out of Anthropic's check without being listed.